**Q: What does the hiring-screener skill actually measure applicants against?**

A: It measures them against a rubric. In the hiring-screener skill, part of Anthropic's Small Business plugin in the GitHub repository anthropics/knowledge-work-plugins, the rubric is defined as the list of things the job actually requires. Everything that happens downstream of it, including the scoring and the ranking of candidates, is measured against that list and nothing else. A quality that never made it onto the rubric has no place in a candidate's result, however much it stands out on a resume.